**Stopping shell commands in Claude Desktop on 3P**

Suppose an administrator wants Claude to stop running shell commands during tasks, the agentic conversations that users start in the Claude tab of Claude Desktop on third-party platforms (3P) under Unified Claude. The fix is one configuration entry: put `"Bash"` in `disabledBuiltinTools`. Before making the change, consider the people who work in Code, since the same entry takes effect in their Code sessions too and not only in tasks.